**Q: Where's the reply text? Claude Managed Agents, Ruby SDK, streaming a session.**

A: It arrives in events whose type is `:"agent.message"`. Such an event holds the agent's words in `event.content`, a collection of content blocks, and each block exposes its text as `block.text`. Iterate over the blocks to print the whole message:

```ruby
stream = client.beta.sessions.events.stream_events(session.id)
# send your user.message here, after the stream is open

stream.each do |event|
  if event.type == :"agent.message"
    event.content.each { |block| print block.text }
  end
end
```

Two details decide whether anything prints. The type is a Symbol, so comparing it with the string `"agent.message"` fails. The stream from this beta API also carries only events that happen after it opens, so open it before sending your message.